**Q: I've got several agents cooperating in one Claude Managed Agents session. Where do I look to see what one particular agent did?**

Look at that agent's session thread. In a multiagent session of Claude Managed Agents (currently in beta), every agent does its work in a session thread of its own, and that thread is the place to examine the activity of that specific agent. Agents in a multiagent session aren't the only thing that produces threads: a workflow run also creates session threads. So a session that uses workflow runs can contain threads that came from those runs as well.